A small team runs a freight-booking product whose agents work around the clock on a self-hosted Claude Managed Agents server. Each Friday one engineer skims a handful of session histories to see whether any agent went off course, and most sessions are never read.

Risk detection, a feature of self-hosted Claude Managed Agents, is built for this job. Once it is turned on, Claude reviews the agents' sessions in a daily check. The feature alerts the team to high-risk behavior, and it can pause risky agents automatically.

To start, the team turns on risk detection, chooses which agents it covers, and runs a first check. The alerts arrive by email, which requires connecting a mail server to the server once. Automatic pause is an option that the team turns on separately.